A product designer has a rough idea for a web tool. He wants to see how an AI-assisted process carries an idea from conversation to a working interface that a machine can check without a person clicking through it.

The Code with Claude workshop "How We Claude Code" walks through such a product workflow in three phases. It is in the `how-we-claude-code/` folder of the anthropics/cwc-workshops repository on GitHub.

1. The first phase goes from an interview to a spec.
2. The second phase covers four divergent design explorations, built as static HTML.
3. The third phase is a Vite + React app whose components emit a machine-readable DOM contract.

The DOM is the browser's structured representation of a page. Because the components emit that contract, an agent or a continuous integration (CI) system can verify them at runtime.